A reviewer on a payments team is studying a practice incident in which the checkout service keeps dying once its pricing cache warms. He wants to know when giving it more memory is justified and what else must be checked.

The sample out-of-memory runbook in Anthropic's claude-cookbooks repository, `managed_agents/example_data/sre/runbooks/oom.md`, is example data for the Claude Managed Agents cookbooks, and it sets a condition. The container's memory limit should be raised if it is below the service's documented working set, the memory the service is recorded as needing. Its example is checkout-svc, which needs ~400Mi after the pricing cache warms. The runbook calls 512Mi "the standard next tier."

A second setting in the Kubernetes deployment manifest comes with a constraint: `requests.memory` must stay at or below the new limit. With a limit of 512Mi, the reviewer confirms that `requests.memory` is no higher than 512Mi.